**We buy Claude through a reseller. My colleague at another company says I have to set a Claude Tag spend limit in the admin settings. How do I do that?**

Those steps don't apply to you. Organizations that have the Claude Tag usage page at `claude.ai/admin-settings/usage/claude-tag` use it to enter a spend limit, a monthly cap on how much of their usage balance Claude Tag can use. If your organization bills through a reseller, that page is not available. Your organization's usage is funded through the reseller instead.